`agent.thread_message_sent` never appears on a Claude Managed Agents (beta) session's event stream for an advisor consultation, in which the primary thread asks a second model for guidance. The platform composes the consultation's input, so the agent sends no message. No `agent.tool_use` events are emitted either. The sent-type event does turn up in one place: list the events of the `anthropic.advisor` thread itself, and the advice appears there as `agent.thread_message_sent`. Advisor models are unavailable on Amazon Bedrock.